**`archive` methods for Claude Managed Agents (Python SDK)**

`client.beta.sessions.archive`, `client.beta.agents.archive`, and `client.beta.environments.archive` clean up a Claude Managed Agents session, agent, and environment in the Python SDK. Each takes the resource's ID and a `betas` argument, shown here as your `BETAS` variable. Archiving is permanent. Skip these calls if you plan to reuse the agent and environment.

```python
client.beta.sessions.archive(session.id, betas=BETAS)
client.beta.agents.archive(agent.id, betas=BETAS)
client.beta.environments.archive(environment.id, betas=BETAS)
```